**I always include every thinking block in my request, so Claude Haiku 4.5 must be reading all of its old reasoning, right?**

Not with the default behavior. What you send and what the Claude API processes can differ. Claude Haiku 4.5 keeps thinking only for the turn in progress, so when a request brings a new user message that isn't a tool result, the API handles it as though the earlier thinking blocks had never been included. Thinking from those earlier turns takes up none of the context window and isn't billed. Your assumption does hold for models that keep thinking from all earlier turns by default, such as Claude Haiku 5.5 and Claude Opus 5.5, where those blocks use the context window and are billed as input.